**One key for all linked organizations, or a key for one**

When a Claude Enterprise customer wants a single Claude Compliance API access key that spans every linked organization, the Primary Owner is the role that can make it. A key made by an Owner reaches no further than that Owner's own organization. In either case the person goes to Organization settings > API, finds Keys and clicks "+Create key".